`CLINotFoundError` is raised by the Python Agent SDK when the Claude Code CLI is not installed or cannot be found. It subclasses `CLIConnectionError`. The constructor accepts `message`, which defaults to `"Claude Code not found"`, and an optional `cli_path`, the path to the CLI that was not found.

```python
class CLINotFoundError(CLIConnectionError):
    def __init__(
        self, message: str = "Claude Code not found", cli_path: str | None = None
    ):
        ...
```